**Safe to override from a flag: `name` yes, `model` no**

Given an agent file that already sets `name` and `model`, only one of them can be overridden predictably on the command line:

```sh
ant beta:agents create --name "Research Agent" < agent.yaml
```

Here `--name` beats the file's value, because Anthropic's `ant` CLI merges a stdin body (JSON or YAML) with flags and favors the flag for top-level scalars and arrays. Adding `--model` would be a mistake: `model` is an object on this beta Claude API command, and which side prevails for objects can vary by `ant` version. Keep it in the body or in flags, never both.